**`user.custom_tool_result` sent to a budget-paused session**

`user.custom_tool_result` is among the events that a Claude Managed Agents (beta) session keeps accepting after it pauses at its budget, the spend cap measured in list cost. The platform records the result and does not issue a model request in response to it. The same holds for `user.tool_result`. The session remains paused at the cap afterward, so the event completes outstanding work without restarting the agent. Work that the budget paused moves again only after the budget is changed or removed.